When a Claude Code mod registers a command or tool, shows a toast, logs a line, sets a status, closes UI, or saves to the store, its test answers with `{ value: undefined }`. The stub names to pass to `on` are `command.register`, `tool.register`, `ui.toast`, `ui.log`, `ui.status`, `ui.close`, and `store.set`. To capture the wording of a toast or log entry, take `e.text` from the stub's second parameter:

```typescript
const toasts: string[] = []
on('ui.toast', ($, e) => {
  toasts.push(e.text)
  return { value: undefined }
})
```